A high school debate coach hears that Claude's spoken conversations have improved and wants to rehearse arguments aloud. She owns a laptop and a phone and is unsure where the feature lives or whether she qualifies. The July 23, 2026 update to voice mode was released in beta to all chat users of the Claude apps on mobile, desktop and web, so either device will do. Anthropic noted, however, that it works best from a phone. To begin there, she opens the Claude mobile app and taps the sound wave icon; if the app is not installed, she downloads it first. Which models she gets depends on her plan: Claude Haiku on the Free plan, expanded models on paid plans.